**`SessionCreateParams.Resource.ofGitHubRepository(...)`**

`SessionCreateParams.Resource.ofGitHubRepository(...)` wraps a `BetaManagedAgentsGitHubRepositoryResourceParams`, the description of one GitHub repository mount, as a session resource. It is part of the beta Claude Managed Agents API in the Java SDK. Use it once per repository when preparing several mounts for the same session, and gather the wrapped values with `List.of(...)`.

```java
import java.util.List;

var resources = List.of(
    SessionCreateParams.Resource.ofGitHubRepository(BetaManagedAgentsGitHubRepositoryResourceParams.builder()
        .url("https://github.com/org/frontend")
        .mountPath("/workspace/frontend")
        .authorizationToken("ghp_your_github_token")
        .build()),
    SessionCreateParams.Resource.ofGitHubRepository(BetaManagedAgentsGitHubRepositoryResourceParams.builder()
        .url("https://github.com/org/backend")
        .mountPath("/workspace/backend")
        .authorizationToken("ghp_your_github_token")
        .build()));
```